Having local checks also fire on every push or PR takes one job that invokes Claude with a verification skill, the instruction file holding those checks. The repository then receives the same checks that the developer runs in Claude Code locally. According to the article "Building verification loops in Claude Code with skills" (July 22, 2026), the place to define that job is GitHub Actions.